**Questions and answers: bracketed markers in the ip-legal cease-desist skill**

The cease-desist skill in the ip-legal plugin, published in Anthropic's claude-for-legal GitHub repository, drafts outgoing cease-and-desist letters in send mode and triages incoming ones in receive mode. Both modes use bracketed markers to show what a person still has to check.

*Which tags show where a citation came from?*
There are six: `[Westlaw]`, `[CourtListener]`, `[Descrybe]`, `[user provided]`, `[model knowledge — verify]` and `[web search — verify]`. Claude is told to preserve them. Any cite whose tag contains `verify` goes to the front of the checking order.

*Why does `[SME VERIFY]` appear next to a trademark test?*
The skill explains that likelihood of confusion turns on multi-factor tests, namely Polaroid, AMF or Sleekcraft, depending on the circuit. The marker asks a subject-matter expert to confirm which test the forum applies. For copyright, the skill frames the question as access plus substantial similarity. In the same assessment of an incoming letter, Claude flags date issues on its face, among them laches, statute of limitations, and registration timing for US copyright statutory damages.

*Where is it recorded that the markers have been cleared?*
Once an outgoing draft is approved, the skill has Claude write a post-send checklist at `<matter-folder>/cease-desist/<slug>/checklist.md`. It lists all `[VERIFY]` resolved and all `[CITE]` filled and verified.

*What else is on that checklist?*
It also covers the final read by the approver, privilege markings stripped from the outgoing letter, the approver's signature, the delivery method executed, proof of delivery retained, the compliance deadline calendared, an escalation plan if the recipient does not respond, and creation of the matter in `matters/` if it is not there already.